# Go/no-go gates for releasing on Claude Fable 5.2

A release manager can hold a move from Claude Opus 5 to `claude-fable-5-2` until each gate below is passed or marked not applicable.

**Gate 1: Retention, checked before all others.** Applies to organizations with a legacy zero data retention (Legacy ZDR) arrangement, under which Claude Opus 5 and Claude Opus 4.8 are available. Go when the workspace has 30-day retention enabled or the Anthropic account team has confirmed eligibility. On the Claude API, Claude Fable 5.2 requests without the required retention get a 400 `invalid_request_error`.

**Gate 2: Encryption keys.** Applies to organizations with customer-managed encryption keys (CMEK). Structured outputs work there for Claude Opus 5 but not for Claude Fable 5.2. Go when no migrated request contains `strict: true` or `output_config.format`, and application code validates output and tool input.

**Gate 3: Capacity.** Applies to everyone. No-go if the capacity plan reuses Claude Opus 5's numbers, because Claude Fable 5.2 is limited separately and allows fewer tokens at every tier.

**Gate 4: Fast mode in the Messages API.** Applies to Claude API requests with `speed: "fast"`. Go when fast mode is confirmed available for the target model and cost has been re-baselined at fast mode prices. The `fast-mode-2026-02-01` beta header does not affect this gate, since Claude Fable 5.2 works with or without it.

**Gate 5: Claude Managed Agents.** No-go while a migrated agent still sets `speed: "fast"`.

**Gate 6: Measurement and instructions.** Applies to everyone, last. Go when the team has rerun its own evals across effort levels, recorded fresh cost and latency figures, and reviewed the system prompts, skills and other instructions carried over from earlier models.